The prospect-intake skill in Anthropic's Claude for Financial Advisors plugin instructs Claude to treat a prospect's files as confidential, whether they were found in a connected tool or uploaded by the advisor. Two limits follow from that instruction. Claude is to read only the files that have been confirmed as belonging to the prospect, and it is to carry into the skill's outputs only the information those outputs need.